**New-Teammate Checklist: Preparing a Laptop for the Anthropic Terraform Provider**

You have joined a team whose Claude Platform resources live in Terraform. Work through this list before you apply anything. The provider is in beta.

- [ ] **Tools.** Install Terraform 1.11 or later and the `ant` CLI. If the configuration contains Managed Agents resources, confirm that the organization has access to Claude Managed Agents.
- [ ] **Shell variables.** An exported `ANTHROPIC_API_KEY` or `ANTHROPIC_AUTH_TOKEN` overrides a login. Remove whichever one your shell exports, using `unset`.
- [ ] **Sign-in.** Run `ant auth login`. It writes your login to a profile, which is a named configuration file that the provider then uses.
- [ ] **Organization ID.** Copy it from the output of `ant auth status` or from the Claude Console's Organization settings page. When the configuration declares `variable "organization_id" { type = string }`, the value is supplied through `TF_VAR_organization_id`.
- [ ] **Provider address.** Check that `required_providers` says `source = "anthropics/anthropic"` before you initialize. No other address is official, and a provider from elsewhere could read your Anthropic credentials, since providers run with access to them.

With those boxes ticked, the session looks like this, with your real ID in place of the zeros:

```bash
unset ANTHROPIC_API_KEY ANTHROPIC_AUTH_TOKEN
ant auth login
export TF_VAR_organization_id="00000000-0000-0000-0000-000000000000"

terraform init    # installs the provider from the Terraform Registry
terraform plan
terraform apply
terraform plan    # expect: No changes
```

- [ ] **Final check.** The plan that follows the apply should say `No changes`. Proposed changes that you didn't make belong in a bug report, filed in the issues of the `anthropics/terraform-provider-anthropic` repository on GitHub.